The Enterprise Frontier Safeguards (EFS) and Enterprise Data Controls terms switch on the Compliance API for a linked Claude Console organization when that organization accepts them. A linked organization is a workload organization that sits beneath a Claude Enterprise parent organization. Once the terms are accepted, the Compliance API starts recording that organization's activity. The change stays local: neither the parent nor the other organizations under the parent get the Compliance API from it. The accepting organization also can't turn the Compliance API off on its own.